**Upgrade runbook: moving `@anthropic-ai/sdk` to 0.136.0 in a project that streams tool calls**

This runbook applies to TypeScript code that defines tools with the beta helper `betaZodTool` and runs them through the Claude API tool runner, which executes tools across several model turns.

**Step 1. Find the spread pattern.** Releases before 0.136.0 need `eager_input_streaming` added onto the tool object that the helper returns. Search for code shaped like this:

```typescript
const getWeather = { ...betaZodTool({...}), eager_input_streaming: true };
```

**Step 2. Move the flag inside the call.** From 0.136.0 onward, `betaZodTool` takes it as an option:

```typescript
import { betaZodTool } from "@anthropic-ai/sdk/helpers/beta/zod";
import { z } from "zod";

const getWeather = betaZodTool({
  name: "get_weather",
  description: "Get current weather for a location",
  inputSchema: z.object({
    location: z.string().describe("City and state, e.g., San Francisco, CA"),
  }),
  run: async ({ location }) => `72°F and sunny in ${location}`,
  eager_input_streaming: true,
});
```

**Step 3. Confirm that no tool lost the flag.** Without it, the API holds back each tool-input parameter, and `input_json_delta` arrives as a single burst at the end. A display of tool arguments that suddenly fills all at once points to a missing flag.

**Step 4. Check the reading code.** The runner is created with `stream: true` and read with nested loops: the outer one walks the runner's iterations, each of which is a message, and the inner one walks that iteration's events.

```typescript
for await (const messageStream of runner) {
  for await (const event of messageStream) {
    // handle event.type
  }
}
```

**Step 5. Review error handling.** With eager input streaming, the runner validates tool input against the Zod schema and never calls `run()` on input that fails. JSON that it cannot parse at all rejects the iteration.